**If I quit the chat, is the session gone?**

*In most CLI chat tools I've used, interrupting the program ends the conversation. I have a Claude Managed Agents session ID and want to talk to the agent from my shell, but I'm nervous about killing it on exit.*

Leaving the chat doesn't end the session. The `ant` CLI opens a chat view of an existing session with this command:

```bash
ant beta:sessions connect "$SESSION_ID"
```

Type your messages in that view. When you press Ctrl+C, you leave the chat and the session keeps running. The command needs an interactive terminal. Where you don't have one, send messages with `ant beta:sessions:events send` and read the replies with `ant beta:sessions:events list`.